Prompting for better reasoning on current Claude models, including Claude 4.6 and later and Claude Haiku 4.5, rests on three techniques. The first is to give a general instruction such as "think thoroughly" in place of prescriptive steps. The second is multishot prompting, meaning several worked examples, each laid out as a problem, the method to apply, and the expected answer. The third is to ask Claude to self-check its answer before finishing. Drop that third technique on Claude Opus 5, which verifies well unprompted and can over-verify when told to check.